**Q: Two Claude Enterprise MCP tunnel deployments here, one on Kubernetes via `helm` and one on Docker Compose. Can I identify both releases the same way?**

No, the method follows the way each one was installed. Releases of the tunnel stack are listed under their Helm chart version, and for the install made with `helm` this command shows it:

```bash
helm list -n mcp-tunnel
```

The Docker Compose deployment is identified through image digests. Open the `.env` file in its deployment directory and match the digests there to a release. As an example, the `tunnel-gateway` digest `sha256:c146ff0fe686494319ef97252d598165e0ae04f75ab0be15b1639bb4db176593` and the `tunnel-client` digest `sha256:c2c8d7e0b49f5cd892d76e9912d87a7c543d929425637d7d2fa7a57d1444f94b` belonged to release 3.0.0, which came out on December 15, 2026.